A game studio's tools programmer, Deshawn, maintains a repository that has grown in layers over the years. Some files end in `.ts`, the interface components end in `.tsx` and `.jsx`, and the build scripts end in `.mjs` and `.cjs`. Before adding code navigation to Claude Code, he wants to know whether one plugin covers all of those file types or only the plain TypeScript ones.

The typescript-lsp plugin for Claude Code, a TypeScript/JavaScript language server plugin from Anthropic's `claude-plugins-official` repository, lists eight supported extensions in its README:

`.ts`, `.tsx`, `.js`, `.jsx`, `.mts`, `.cts`, `.mjs`, `.cjs`

Every extension in Deshawn's repository appears on that list. The three he does not currently use, `.js`, `.mts` and `.cts`, are supported as well, so files of those types would also fall within what typescript-lsp handles.